**Connectors for the support incident postmortem in Claude Cowork**

A connector gives Claude direct access to a tool, and the support incident postmortem in Claude Cowork uses one per tool:

- **Slack** reads the war-room channel end to end and pulls every status update, decision and timestamp.
- **Zendesk**, added as a custom connector, pulls every ticket opened during the impact window, with the customer's own words.
- **GitHub** is optional and lists the deploys and merged changes in the 24 hours before the incident started.

The user controls permissions and access for these tools.